**Finding the place for each Managed Agents definition in a repo**

Organizing Managed Agents resources as files comes down to a folder per kind. An agent goes in a file such as `agents/summarizer.md`, a deployment in `deployments/nightly.md`, a memory store in `memory_stores/notes.yaml` and a vault in `vaults/team.yaml`. An environment's create body goes in a file like `environments/cloud.yaml`. Skills differ in being directories, each with a root `SKILL.md`, as in `skills/pr-summary/SKILL.md`. A generated `claude-lock.json`, committed with the rest, tracks the IDs. The command that reads this layout and syncs it to the Claude API is `ant apply`, in `ant` CLI 2.18.0 or later.